Publishing a whole directory as a Claude skill does not require writing one `file` block per file by hand. One condition applies: the directory must have the same name as the `name` in its `SKILL.md`. For a directory called `runbooks`, the Anthropic Terraform provider's documentation generates the blocks with a `dynamic "file"` block inside an `anthropic_skill` resource:

```terraform
dynamic "file" {
  for_each = fileset(path.module, "runbooks/**")
  content {
    path   = file.value
    source = "${path.module}/${file.value}"
  }
}
```